**A wait of up to 5 minutes on a cold prompt cache**

Up to 5 minutes is how long Claude Code may now hold off for a subagent's pending response when the prompt cache is cold. The wait was introduced in release 2.1.318 and is limited to sessions with telemetry turned off or running on Vertex, Foundry or Bedrock. What does the waiting is a subagent progress summary.